**When is `prefix_mismatch_behavior: "drop_block"` a legitimate choice, and when is it a cover-up?**

This Claude API setting, used with the `thinking-binding-controls-2026-08-01` beta, drops replayed thinking blocks that fail the prefix check instead of returning a 400. It has three good uses: measuring what enforcement costs, serving as a recorded stopgap while you fix an edit, and handling a planned drop, such as the one after a summary you wrote yourself. Leaving it on permanently to mask a change your code keeps making is the misuse.

Run evals on your own workload before relying on it. While it is on, count the responses in each session whose `input_transformations` contains a `prefix_binding_mismatch` entry, and fix the edit behind them.